**When one of our agents gets a new memory, what shows up in Claude's compliance activity feed, and can I tie it to the memory's history?**

Creating an agent memory document produces a `platform_memory_created` activity, returned by the Claude Compliance API at `GET /v1/compliance/activities` as a `PlatformMemoryCreated` object. It always includes `memory_id`, the tagged ID of the memory (like `"mem_01HX..."`), and `memory_store_id`, the memory store it belongs to (like `"memstore_01HX..."`). For the history link, use `memory_version_id` (like `"memver_01HX..."`), which names the memory version this change produced and connects the event to the version history. That field is optional and nullable, so check for it before using it.